**Q: Does the sample Python audit wrapper for Claude's bash tool shorten what the caller gets back? I noticed a slice in there.**

Only the log entry is shortened. Here is the wrapper, where `session` is the object holding your persistent bash process:

```python
import logging

logging.basicConfig(level=logging.INFO, format="%(asctime)s %(message)s")


def execute_and_log(session, command):
    logging.info("command=%r", command)
    output = session.execute_command(command)
    logging.info("output=%r", output[:200])  # first 200 characters
    return output
```

The `basicConfig` call sets the level to `INFO` and prefixes each message with a timestamp. `execute_and_log` logs the command, runs it, and logs `output[:200]`, the first 200 characters. The `return` statement then hands back the full `output`. If that output is large, truncate it in a separate step before sending it to the Claude API as a `tool_result`.